HIPAA readiness lets Claude API data be retained with safeguards that protect protected health information (PHI). Zero data retention (ZDR) works differently: it prevents prompts and responses from being stored at rest after the API response is returned, except where needed to comply with law or combat misuse. For organizations handling PHI, HIPAA readiness is an alternative to ZDR, so both are not required. The two arrangements cover different sets of features.